**Missing `jq`, or a script that never starts**

*I copied two hooks into Claude Code. One prints "jq: command not found", and the other script doesn't seem to run at all. What am I missing?*

These are separate problems. The first hook uses `jq` to parse JSON and can't find it. Either install `jq` or parse the JSON with Python or Node.js; Claude Code hooks don't require `jq` in particular.

For the second hook, a script that isn't running at all may need to be made executable. Run this command, substituting your script's name:

```bash
chmod +x ./my-hook.sh
```